To shrink its payloads, a wine-pairing kiosk removes all of Claude's reasoning from the conversation before it sends back the cellar inventory that Claude asked for. No request has failed, so the developer assumes that the shortcut is harmless.

The shortcut has a hidden cost on the Claude API. Once a tool result arrives, Claude picks up the same response where it paused, and it needs the reasoning that led to the call. Code that drops all the thinking blocks makes Claude lose that reasoning, even when no error appears.

The kiosk should store the assistant message exactly as received and send it whole ahead of the tool result, with every `thinking` and `redacted_thinking` block in its original order. When the message goes back unchanged, Claude continues from its reasoning about the guest's meal.